Update User (`POST /v1/organizations/users/{user_id}`) in the Claude API's beta organization endpoints accepts two roles for Claude Enterprise organizations: `user` and `managed`. The second has an extra permission requirement. Changing a User's role to `managed` needs the `write:rbac_groups` scope in addition to `write:members`.

```json
{
  "role": "managed"
}
```